`getFullTranscriptionHistory()` returns the full transcription history in the Zoom Video SDK for Web. It is a method of the transcription client obtained from `client.getLiveTranscriptionClient()`. Its return type is not fixed: the Zoom plugin's transcription guide warns that it may return a Promise for large histories (100,000+ records). Code should therefore test `history instanceof Promise` and await the value when the test is true.

```javascript
const history = transcriptionClient.getFullTranscriptionHistory();

// May return Promise for large histories (100,000+ records)
if (history instanceof Promise) {
  const records = await history;
  displayHistory(records);
} else {
  displayHistory(history);
}
```